A freelance developer has a list of new Zoom accounts waiting on activation, each with a paused promise. She needs the endpoint that hears from Zoom and wakes the right one.

In the Zoom plugin's "User and Meeting Creation Chain" use case, an Express handler does it. `pendingUsers` is a Map from user ID to the stored `resolve`, `timeout` and `user`:

```javascript
app.post('/webhooks/zoom', (req, res) => {
  const { event, payload } = req.body;
  if (event === 'user.activated') {
    const userId = payload.object.id;
    const pending = pendingUsers.get(userId);
    if (pending) {
      clearTimeout(pending.timeout);
      pendingUsers.delete(userId);
      pending.resolve({ ...pending.user, status: 'active' });
    }
  }
  res.status(200).send();
});
```

For a `user.activated` event, the ID comes from `payload.object.id`. A pending user has its timeout cleared, its entry removed and its promise resolved with status `active`. Other events and unknown users change nothing, but every request still gets HTTP 200.